An on-call engineer at a ticketing company saw Claude API traffic jump sometime on Tuesday, but her existing report shows one total per day and hides when it happened.

Her report uses the legacy `GET /v1/organizations/usage_report/messages` endpoint, where `bucket_width` sets the time granularity: `"1d"` (the default), `"1h"` or `"1m"`. The `limit` parameter caps how many time buckets come back, and its values depend on the width. For `"1d"` the default is 7 days and the maximum 31; for `"1h"`, 24 and 168 hours; for `"1m"`, 60 and 1440 minutes.

A full day at minute resolution needs the maximum:

```bash
curl -G https://api.anthropic.com/v1/organizations/usage_report/messages \
    -H 'anthropic-version: 2026-10-21' \
    -H "Authorization: Bearer $ANTHROPIC_API_KEY" \
    -d 'starting_at=2025-08-05T00:00:00Z' \
    -d 'bucket_width=1m' \
    -d 'limit=1440'
```

Anything newly built belongs on `GET /v1/organizations/analytics/usage` instead.